**Q: I assumed my tool function for the Anthropic Go SDK's `toolrunner` package could just return `(string, error)`. Is that the right shape?**

Not quite. A handler, the function that executes a `BetaTool`, takes a `context.Context` and the tool's input, and it returns an `anthropic.BetaToolResultBlockParamContentUnion` together with an `error`. To return text, put it in an `anthropic.BetaTextBlockParam` and set a pointer to that as the union's `OfText` field:

```go
type GetWeatherInput struct {
	City string `json:"city"`
}

handler := func(ctx context.Context, input GetWeatherInput) (anthropic.BetaToolResultBlockParamContentUnion, error) {
	return anthropic.BetaToolResultBlockParamContentUnion{
		OfText: &anthropic.BetaTextBlockParam{
			Text: fmt.Sprintf("Weather in %s: 72°F, sunny", input.City),
		},
	}, nil
}
```

The second parameter is your tool's input struct, `GetWeatherInput` in this case. On success the handler returns the union and a `nil` error.